Getting Claude's answer back as a Ruby object takes two steps with the Anthropic Ruby SDK's structured outputs support. First, define an `Anthropic::BaseModel` subclass and pass it as `format` inside `output_config`. Second, read the returned message's parsed form, which is an instance of that subclass. The accessor for it is `message.parsed_output`.

```ruby
class FamousNumber < Anthropic::BaseModel
  required :value, Float
end

class Output < Anthropic::BaseModel
  required :numbers, Anthropic::ArrayOf[FamousNumber], min_items: 3, max_items: 5
end

message = client.messages.create(
  model: Anthropic::Model::CLAUDE_OPUS_5_6,
  max_tokens: 1024,
  messages: [{ role: "user", content: "give me some famous numbers" }],
  output_config: { format: Output }
)

message.parsed_output
```